**If advice from a stronger model helps weak executors, then the weaker my executor, the bigger the payoff. Right?**

Only up to a point, because the benefit has a floor. In a multi-model topology for a Claude-powered app, the executor does the work and an advisor model supplies guidance. Advisors pay off when the executor is genuinely weak, meaning below the tier of the lead model. Past the floor, the payoff does not continue, so it can't be extended to arbitrarily weak executors. An executor at the lead's tier falls outside the exception too. Treat a weak executor as grounds for a task-shape preflight in your eval-driven cost-reduction search, and compare the result with what one model achieves by adjusting effort.